**Reporting a screen reader or terminal problem in Claude Code**

When the Claude Code CLI fails to work properly with a screen reader or a terminal, gather these details first: which operating system is in use, which terminal application, and which screen reader, with its version. Write a title that mentions the screen reader. The report is then filed as an issue in the Claude Code GitHub repository, at https://github.com/anthropics/claude-code/issues.